Setting the noise bar is the first measurement task when an eval is used to cut the cost of a Claude-powered app. The bar is a number that states how large a difference in score or cost has to be before anyone believes it. It is obtained before round 1 by running the unchanged configuration through the eval repeatedly and looking at how much the results move. Later candidates, such as a prompt edit, an effort cut or a model swap, are read against that number.